**Q: Which capabilities go in the SDK config for a Zoom App using Collaborate mode?**

The Collaborate mode example in the Zoom plugin for Claude (in Anthropic's `knowledge-work-plugins` repository) lists seven capabilities in `zoomSdk.config()` and sets `version` to `'0.16'`. The SDK itself is imported from `@zoom/appssdk`:

```javascript
import zoomSdk from '@zoom/appssdk';

await zoomSdk.config({
  capabilities: [
    'startCollaborate', 'onCollaborateChange',
    'connect', 'postMessage', 'onConnect', 'onMessage',
    'getMeetingUUID'
  ],
  version: '0.16'
});
```

`startCollaborate` and `onCollaborateChange` match the call that starts the shared session and the event that reports collaborate state changes. `connect`, `postMessage`, `onConnect` and `onMessage` are the calls and events for messaging between app instances. `getMeetingUUID` returns the meeting ID that can serve as a room identifier.